To state a token total for a whole task in a Claude API request from Ruby, write a hash with the unit and the amount, and nest it under `output_config`. Since the feature is in beta, the request must use the Anthropic Ruby SDK's beta messages method and list `"task-budgets-2026-03-13"` in `betas:`. The feature is the task budget, and its key is `task_budget`.

```ruby
budget = { type: :tokens, total: 64_000 } # 64,000 tokens

response = client.beta.messages.create(
  model: :"claude-opus-5-6",
  max_tokens: 16000,
  output_config: { task_budget: budget },
  messages: [{ role: "user", content: "Audit the test suite" }],
  betas: ["task-budgets-2026-03-13"]
)
```